Customer-managed encryption keys limit what an organization can do with Claude Fable 5.2 and Claude Mythos 5.2: structured outputs aren't available for either model there. The limit applies to both parts of structured outputs, namely strict tool use (the `strict: true` setting) and JSON outputs. Requests from such an organization should leave `strict` out, and the application's own code should validate the input of each tool call.